An operations analyst spends a free day working through several Claude Academy courses back to back and collects completion badges, which Academy awards for passing a course's quizzes. On the next course he fails a quiz, tries to retake it, and finds it closed. He suspects he has used up his attempts.

Claude Academy has no cap on quiz attempts, and a retake is normally available immediately. What can close a quiz is the daily limit on completion badges. A learner who has hit that limit has to wait, and quizzes in courses where the badge isn't yet earned become available again at midnight US Pacific time.

The analyst works out when midnight Pacific falls in his own time zone and returns after that to retake the quiz.